# Design note: GitHub repository access for Claude Tag

Claude Tag, Claude's presence in Slack for Team and Enterprise organizations, gets GitHub access in two separate stages.

## Stage one: install the app

The Connect GitHub step, second in setup, shows up when the GitHub organization lacks the Claude GitHub App. A GitHub organization owner performs the installation. The step does nothing beyond that, so no repository is granted to Claude Tag yet. It is also optional during setup: both the installation and the grants can be done later.

## Stage two: grant repositories

Grants are made afterward on the Claude Tag admin page, at claude.ai's Organization settings › Products › Claude Tag. A grant can cover all of Slack, one workspace, or one channel. These levels are called scopes, and under `Claude’s access` the `Channels` tab has a page for Slack and for each workspace and channel. Access is packaged in access bundles, which are named sets of connections, repository grants, domains, plugins, and instructions that attach to a scope.

## Floor and ceiling

Narrower scopes only ever add. A grant for all of Slack or for a workspace is a floor, and a bundle bound to a workspace or channel puts more repositories on top of it.

Suppose `handbook` is granted for all of Slack and a bundle on the #payments channel grants `billing-api`. That channel reaches both repositories, and its bundle cannot subtract `handbook`. A repository meant for a single channel belongs in that channel's bundle and not in a wider grant.

The ceiling sits upstream of every bundle. It is the repository selection of the Claude GitHub App installation on github.com, so that selection is where to cap which repositories Claude Tag can reach at all.